Net worth history, goals and monthly income each have a tool of their own when Claude reads a user's personal finance data: `get-networth-history`, `get-goals` and `get-monthly-income`. Accounts are covered by three more, namely `get-accounts`, `get-account-balance-history` and `get-account-performance`. All six belong to the currently read-only connector for Copilot Money, the personal finance app listed in the Claude marketplace.